**Kitces research cited for Claude for Financial Advisors**

Kitces research, as cited by Anthropic when it announced Claude for Financial Advisors, found that a typical advisory practice spends only a sixth of its time in client meetings. According to Anthropic's announcement, the remaining time goes to work around those meetings: piecing together information across systems to prepare, plan and document what was discussed. Anthropic used the figure to support its statement that time is scarce among financial advisors.